Tidying the Compose file for a construction firm's project-documents connector, an engineer sees three long mount lines on one container and thinks of replacing them with a single mount of the whole `data` folder.

The narrow mounts are deliberate. In a Claude Enterprise MCP tunnel on Docker Compose, the proxy service `mcp-proxy` must not read the certificate authority (CA) key or the connect token. It receives only its config, certificate and key:

```yaml
    command: ["-config=/etc/mcp-gateway/config.yaml", "-tunnel-domain=${TUNNEL_DOMAIN:?}"]
    volumes:
      - {type: bind, source: ./config/mcp-proxy.yaml, target: /etc/mcp-gateway/config.yaml, read_only: true, bind: {create_host_path: false}}
      - {type: bind, source: ./data/tls.crt, target: /data/tls.crt, read_only: true, bind: {create_host_path: false}}
      - {type: bind, source: ./data/tls.key, target: /data/tls.key, read_only: true, bind: {create_host_path: false}}
```

Every mount is read-only and sets `create_host_path: false`. The connect token lives at `./data/connect-token`, so mounting the full folder would expose it to the proxy.